**Improving a YOLO model's results**

Making an Ultralytics YOLO model better may involve comparing experiments in Ultralytics Platform, following a systematic improvement playbook, or launching a hyperparameter search or autotraining. Improvement and comparison can be done in Platform or in code. Of the eight skills in the Ultralytics YOLO plugin for Claude, the one described for this purpose is `yolo-tuning`.